**Q: We reassigned an admin on our Zoom account, and now Contact Center API calls return 401. Am I right to suspect the reassignment?**

It is a reasonable suspect. For Zoom Contact Center API 401 errors, the Contact Center reference in the Zoom plugin, a partner-built Claude plugin in Anthropic's knowledge-work-plugins repository, advises confirming that the account context has not drifted, and it notes that owner or admin reassignment can break behavior. The reference also says to regenerate the token after any scope or role change. In your case, check who now holds the owner and admin roles, and generate a new token if a role or scope has changed.